**Q: First time running the background-deploy example for Claude Managed Agents. What does a healthy finish look like in the terminal?**

Expect the agent's messages first, then one closing line:

```text
Session idle: end_turn
```

That line tells you the agent's turn is over. The Python program from the async tools tutorial (beta, `managed-agents-2026-04-01`) asks for a deploy, runs the custom `deploy` tool in the background and requests a release note meanwhile. It prints the text of every `agent.message` event as it reads the stream. When a `session.status_idle` event arrives with a stop reason other than `requires_action`, it prints the reason and exits the loop, and `end_turn` is the reason on a normal run. The text above the closing line changes in wording and order between runs, so judge completion by the last line.